**Q: Claude Fable 5.2 input costs double what Opus 5.6 input costs. Are its cached reads double too?**

A: They come out equal. A prompt cache read is priced as a percentage of base input, and the percentage depends on the model. Claude Fable 5.2 charges 2.5% of $8 per million tokens, and Claude Opus 5.6 charges 5% of $4, so both land at $0.20. The rates are:

- **2.5%:** Claude Fable 5.1, Fable 5.2, Mythos 5.1, Mythos 5.2
- **5%:** Claude Opus 5.5, Opus 5.6, Sonnet 5.5, Sonnet 5.6
- **10%:** other Claude models

Look up the rate for each model you use, since no single percentage covers all of them.